**Q: How do I tell whether Claude or Claude's code triggered a tool call?**

Read the `caller` field of the `tool_use` block. Programmatic tool calling (PTC) in the Claude API lets Claude write code that calls your tools from the code execution environment, and `caller` separates those calls from the ones the model makes itself. In the Claude Cookbook's Python tutorial of November 24, 2025, which uses the beta Messages API with the `advanced-tool-use-2025-11-20` beta, `"code_execution_20250825"` marks a call from the code execution environment and `"direct"` marks a call by the model:

```python
caller_type = block.caller["type"]
if caller_type == "code_execution_20250825":
    print(f"[PTC] Tool called from code execution environment: {block.name}")
elif caller_type == "direct":
    print(f"[Direct] Tool called by model: {block.name}")
```

One tool can accept both kinds of call when its `allowed_callers` list is `["direct", "code_execution_20250825"]`.